An agent that never uses the web, although its default toolset gave it web access on the hosted service, is showing a known gap on a self-hosted Claude Managed Agents server. Web tools are off after installation, and default-toolset agents lose them with no error. Naming a web tool and leaving it on makes the gap visible, because that agent can't be saved. Set up web tools on the server, and check your inference provider too: web tools and fast mode both depend on it.